A research group's channel in Slack handles long analytical questions, and Dr. Osei wants each new conversation with Claude there to begin on a different model than the rest of the company uses. Until now she has filed requests with IT and waited.

If she is made a Claude Tag channel manager for that channel (an Enterprise plan role for setting up Claude in specific channels without being an Owner), she can change this herself. She opens the channel's Configure page from the **Configure** link in a Claude reply and uses the **Default model** card on the **General** tab.

Her choice sets the model that new threads in the channel start on. The list is limited to the models her organization allows. Selecting **Inherit** keeps the workspace or organization default instead.